Late invoices raise two questions: which to pursue first, and what to say to each customer. Claude answers both by putting overdue invoices in ranked order and writing one reminder draft per invoice, shaped by that customer's earlier payment behavior. It draws on tools such as Airwallex, Gmail, Microsoft 365, Intuit QuickBooks, Stripe and Xero. The skill that does this is invoice-chase, included in the Small Business plugin, which requires a Pro, Max, Ultra, Team or Enterprise plan.